Tidying up after a Claude Managed Agents run can do irreversible damage if the cleanup code retires resources. Once retired this way, a memory store refuses writes, and agents, environments, sessions, vaults and credentials are left read-only, with no call available to restore any of them. Sessions and production agents, environments, vaults and memory stores should be left alone unless the user has explicitly requested archiving or deletion. The one-way operation in question is archiving, invoked in the SDK as `.archive()`.